A film production tool for call sheets logs the agent ID on every sign-in. One studio says that several different callers were active in a session, yet the log shows a single ID, and the developer wonders whether entries are being overwritten.

One documented exception can produce this. In Claude Managed Agents workload authorization grants (beta, available by request), the short-lived JWTs sent to the tool's token endpoint, `agent_id` normally holds the ID of the agent that makes the call. For an inline agent or an outcome evaluation, it holds the ID of the session's agent instead.

The grant also carries `workspace`, the ID of the workspace that the session runs in, such as `wrkspc_01JwQvzr7rXLA5AGx3HKfFUJ`. Anthropic sets both claims. The authorization server can narrow access by either one; checking only the issuer admits every agent in the studio's organization.